**Context windows, caching and session readouts in Claude Code**

A context window is the amount of text a model can hold in a session, and auto-compaction is the mechanism Claude Code uses to keep a session inside a limit. Version 2.1.223 changed it in two ways.

The first concerns the environment variable `CLAUDE_CODE_DISABLE_1M_CONTEXT`. It had applied to a fixed list of models. From 2.1.223 it holds every Claude model with a native 1M window to 200K, using auto-compaction, and a warning appears at startup when auto-compaction isn't holding the session to 200K.

The second concerns model IDs that Claude Code does not recognize. Such sessions could previously grow past the context window assumed for them; auto-compact now keeps them within it. This setting restores the earlier behavior:

```bash
CLAUDE_CODE_DISABLE_UNKNOWN_MODEL_WINDOW_ENFORCEMENT=1
```

Version 2.1.221 had already addressed cost and visibility. Permission checks in auto mode began reusing the cached conversation prefix from one decision to the next, which reduced their prompt-cache costs. The Stats panel began counting cache tokens in its token totals and breaks usage into four parts: input, output, cache read and cache write. The `/status` command also gained a readout of the session kind, reporting either `interactive` or a background job that is `attached` or `unattended`.

One provider-specific change arrived in 2.1.221 as well. On Google Vertex AI, tool search was re-enabled for Claude 4.5-generation and newer models.